Two colleagues at a media company are deciding whether one session could serve them both. One has only just installed Claude Code. The other already runs a Model Context Protocol (MCP) setup and wants to grow it across more teams.

The webinar "Building with MCP and Claude Code: Sentry's 0 to 1 Story", available on demand on claude.com, is meant for both of them. It is aimed at people just getting started with Claude Code and at people looking to scale their MCP implementation, with takeaways from Sentry's CPO and Co-founder, David Cramer. The session also includes a Q&A with technical experts, where a customer practitioner and Anthropic's Applied AI team answer questions about scaling agentic AI in an organization. The newcomer gets practical use cases, and the colleague with the larger setup gets the discussion of scale.